**SNOMED CT Terminology: the `snowstorm_` tools**

The SNOMED CT Terminology connector for Claude includes four tools named with the `snowstorm_` prefix. The prefix matches Snowstorm, the configured instance to which the connector acts as a stateless proxy. Each of the four is read-only and leaves terminology data unmodified. In alphabetical order, their names are:

```
snowstorm_get_concept_native
snowstorm_list_codesystems
snowstorm_list_versions
snowstorm_search_concepts
```